Claude for Manufacturing's degradation map covers plants that run on exported files. Without live connectors, every skill runs its file-only path and names which sources were file-sourced. Systems named in onboarding step 1 whose connector options were never reviewed stay on exports and appear on the gaps list as "connector options not reviewed". If the export folder path is missing, `data-consolidate` and `daily-production-report` ask once per run and produce an export request specification if none exists. Lacking an export file inventory, those two skills identify files by header signature and ask the user to confirm each file.